Dana administers a university lab's cloud account and holds AWS credentials: an access key ID, a secret key and a session token. She has been asked to remove a leftover Managed Agents session on Claude Platform on AWS and is unsure where those three values belong in a curl command.

The example for the beta Delete Session endpoint on Claude Platform on AWS authenticates with AWS SigV4 request signing:

```bash
curl https://aws-external-anthropic.$AWS_REGION.api.aws/v1/sessions/$SESSION_ID \
    -X DELETE \
    -H 'anthropic-version: 2026-10-21' \
    -H 'anthropic-beta: managed-agents-2026-04-01' \
    --aws-sigv4 "aws:amz:$AWS_REGION:aws-external-anthropic" \
    --user "$AWS_ACCESS_KEY_ID:$AWS_SECRET_ACCESS_KEY" \
    -H "x-amz-security-token: $AWS_SESSION_TOKEN" \
    -H "anthropic-workspace-id: $ANTHROPIC_AWS_WORKSPACE_ID"
```

The `--aws-sigv4` option contains her region and the name `aws-external-anthropic`. Her access key ID and secret key go into `--user`, joined by a colon, and the AWS session token goes into the `x-amz-security-token` header. Dana confirms `$SESSION_ID` first, because the deletion is permanent.